**Egress policy: what it adds and where it must be enforced**

An egress policy limits the outbound connections of the container that runs the browser for Claude's browser toolset (beta, Anthropic Python and TypeScript SDKs). Enforced by the container's network, it closes two holes. Request interception in the driver, the code operating the browser, can't observe every request. The URL policy, the function that vets `navigate` URLs, has no view of where a name resolves. One limit remains: loopback inside the container is invisible to rules that are enforced outside it.